A freelance web developer, Petra, juggles five feature branches in one client's repository and has dozens of past Claude Code sessions. To get back to last Tuesday's checkout discussion she scrolls the whole list, opening the wrong conversations along the way. She has even started a text file matching sessions to branches.

The session resume screen in Claude Code can do that sorting. Version 2.0.27, released October 24, 2025, added current branch filtering and search to that screen for easier navigation. Petra checks out the branch she was working on, filters the resume screen to the current branch, and searches for the session she wants.

If approvals look different after she updates, that is expected: 2.0.27 also brought a new UI for permission prompts. A later release, 2.0.64 (December 10, 2025), added named sessions through `/rename` and `/resume <name>`.